A wholesale bakery's developer has two nearly empty discovery files and a token address with `?env=prod` on the end. Order-taking agents from a self-hosted Claude Managed Agents deployment will use workload authorization grants, signed JWTs traded for access tokens, so both files need exact values.

The OAuth authorization server's metadata needs the exact `issuer`, the JWT bearer grant type in `grant_types_supported`, and an `https` `token_endpoint` with no query, so `?env=prod` has to go. If the token endpoint is on a private address, it must share the issuer URL's host.

The metadata of the MCP server, the tool server that agents call, points back to that issuer:

```json
{
  "resource": "https://orders.bakery.example/mcp",
  "authorization_servers": ["https://auth.bakery.example"]
}
```

Here `resource` is the URL that agents call, and `authorization_servers` includes the authorization server's exact issuer URL. Both documents are served with no redirect.